**When can a team expect more frequent updates from prompting Claude Sonnet 5.5?**

Two conditions accompany the stated result: the request runs at `high` effort, and the model has a tool it can use to message the user. In that setup, Claude Sonnet 5.5 updates the user more frequently and its longest quiet stretches shrink, with no measurable change in the quality of the task. What produces this is a reminder, sent by the harness during a quiet tool-calling turn, to say a few words about the current work.